Tom recently started his own advisory practice and has connected only his CRM and email so far. A colleague described being offered exposure breakdowns and projections after each meeting prep, and Tom wonders why his closing menu is shorter.

The difference is intended. The `/pre-meeting` skill in Anthropic's Claude for Financial Advisors plugin tells Claude: "Only offer what this run can actually deliver." The four further analytics reads (thematic and factor exposure, concentration and flagged issues, a peer or model comparison, and a wealth projection) need an analytics platform and a portfolio saved on it. With no analytics platform, or with no saved portfolio, those reads are left off the menu entirely rather than offered and then withdrawn. Tom has no analytics platform, so none of the four appears. An advisor who has one but declined the save sees the same omission.